**Letting plugin users follow your commits in Claude Code**

To have users receive new commits of your plugin without you editing a version string, make sure that Claude Code falls back to the commit SHA when it computes the version. That takes removing the `version` field from two places: the plugin's manifest and its marketplace entry. The opposite choice is a manifest pin such as `"version": "1.0.0"`. Since the manifest takes precedence (in marketplaces added by source, for every source type but `command`), users keep their cached copy until that string changes.